`aiplatform.googleapis.com`, or any other request host containing `aiplatform`, signals that Claude traffic is going to Vertex AI, the offering that Google operates. `claude.googleapis.com` signals the other one: Claude Models on Google Cloud (Anthropic managed), where Anthropic operates the API. Both examples end in `googleapis.com`, so the part to read is what comes before it. The host is one of the checks that tell the two Google Cloud offerings of Claude apart.